**My agent saves notes scraped from web pages and reloads them next session. System prompt seems like the natural home for memory, right?**

Probably not for those notes. In a Claude API conversation, the placement of a file or stored memory depends on who controls it and whether it should be trusted:

- **System message:** only if you, the developer, alone control the file.
- **User message:** allowed for a file that your user expects Claude to follow.
- **`tool_result` block only:** a file or stored memory that your user wouldn't expect Claude to trust.

Notes gathered from arbitrary pages likely fall in the third group. That rule covers the first version as well as updates, so don't seed the opening message with them. Memory files re-read into the system prompt on each request also cause the preserved-thinking break `system_rerendered`.